Helen leads product at a survey-software company. Her team has a remote MCP server and a set of skills explaining how to build good surveys with it. She wants both in Anthropic's directory, without customers ending up with every tool showing twice.

For a company's own product, the approach is two submissions in the developer portal at claude.ai/directory/manage. First comes the server, submitted as an **MCP connector**, the listing type for one remote MCP server identified by its URL. Second comes the **Plugin bundle**, the plugin folder from GitHub whose skills teach Claude how to use that server. The detail that addresses Helen's worry is the address: the bundle's MCP server configuration should point at the same URL as the connector. People who have both the connector and the plugin then see one set of tools instead of two.